`paths` and `document_ids` are the two file-naming fields of `file_upload`, a browser tool in Anthropic's beta Messages API. `paths` is an array of file paths on the browser executor's filesystem. `document_ids` is an array of references to files that the harness has staged, intended for deployments where the browser executor cannot read the caller's filesystem. Both fields are optional and nullable arrays of strings with `minItems: 1`, although at least one of the two is required.

```json
{
  "target": {"type": "ref", "ref": "ref_7"},
  "paths": ["invoice.pdf"]
}
```